`max` effort on most Claude Opus 4.7 workloads adds significant cost for relatively small quality gains. It can also cause overthinking on some structured-output or less intelligence-sensitive tasks, so save it for frontier problems. Effort is the token-spending level in the Messages API. At `max` or `xhigh`, set a large `max_tokens` so that the model has room to think and act across subagents and tool calls. About 64k is a reasonable start, to be tuned afterward. Example Python arguments:

```python
model="claude-opus-4-7",
max_tokens=64000,
output_config={"effort": "max"},
```